A law firm that keeps its work in a Referent workspace and wants Claude connected to it can find a plugin for that purpose in the Claude marketplace. The link between Claude and the workspace runs over MCP (Model Context Protocol). The plugin is named Referent, and "Legal AI Native CRM for law firms" is how its marketplace listing characterizes the product.